`workspace:read:list_workspaces` is a Zoom granular OAuth scope that, along with `workspace:read:list_workspaces:admin`, covers three endpoints: List workspaces, Get a workspace, and List workspace additional information with time range. Changes to workspaces are admin-only in the Zoom plugin's granular-scopes reference (Anthropic's knowledge-work-plugins repository): Create a workspace takes `workspace:write:workspace:admin`, Update a workspace takes `workspace:update:workspace:admin`, and Delete a workspace takes `workspace:delete:workspace:admin`.